**`memory_version_id` in `anthropic_beta_bedrock_memories`**

`memory_version_id` is a read-only field on items from the Anthropic Terraform provider's `anthropic_beta_bedrock_memories` data source, which lists memories in a memory store. It holds the ID, in the form `memver_...`, of the memory version that contains the memory's current content. Memory versions do not have a flag that marks the latest one, so their IDs are compared with this field instead.